**Avoiding dead slash commands in claude-for-legal skills**

A user who types `/triage` when the skill is really `/use-case-triage` gets no result, because the shortened name does not exist as a command. To prevent this, any slash command that a `claude-for-legal` `SKILL.md` tells someone to run has to equal the skill's directory name under `skills/`. The `cold-start-interview` and `customize` skills are singled out for attention. Mentions of other plugins in the form `/<other-plugin>:<skill>`, or of Claude Code built-ins like `/plugin` and `/mcp`, remain allowed. The repository's CLAUDE.md titles this rule "Skill names in prose must be canonical."